To show a long table one page at a time, a dashboard can render just a slice of its data, 50 rows by default, and label it with a count like "Showing 1-50 of 2,340". The slice begins at the page number times the page size, and `Math.min` keeps its end from passing `data.length`. Anthropic's build-dashboard skill, in the data plugin of the knowledge-work-plugins repository, gives this pattern as a function named `renderTablePage`.

```javascript
function renderTablePage(data, page, pageSize = 50) {
    const start = page * pageSize;
    const end = Math.min(start + pageSize, data.length);
    const pageData = data.slice(start, end);
    // Render only pageData
    // Show pagination controls: "Showing 1-50 of 2,340"
}
```